**Q: Does message threads have its own pricing or rate limits?**

Anthropic says that standard Claude token rates and existing rate limits apply when you use message threads, the Messages API feature that lets an agent send only its new messages each turn. These were the terms given when the public beta was announced on November 2, 2026. For cost planning, note that token usage stays the same with message threads: each request is smaller, but Claude still reads the full conversation on every turn, and those tokens fall under the standard rates.